**Why a fixed Cowork requirement still shows as missing on Linux**

You installed the missing package or loaded the missing kernel module, yet the Claude desktop app on Linux (beta) still says the requirement is unmet. That happens because the check runs a single time, when the app starts, so changes made afterward go unnoticed until the next launch. The procedure therefore has two parts: meet whichever requirement the message names, and then restart the app. These launch-time checks belong to Cowork, the desktop feature for longer agentic work, which on Linux runs its tasks in a virtual machine hosted with QEMU and KVM.